Customers of a camera-rental shop ask its AWS-hosted assistant about newly announced lenses, and the assistant has nothing current to draw on. The developer considered writing a scraper, then wondered how he would limit which runs could use it.

For Claude Managed Agents on Amazon Bedrock (beta), the fit is AWS's Web Search Tool. It is one of the MCP tools that Amazon Bedrock AgentCore Gateway gives to agents, and AWS describes it on its "Add tools and skills" page. Two things control access to a gateway's tools: the IAM role that the session runs as, and the gateway's own authorization. If a search call is refused, those are the two places to look.

The agent toolset's own web search and web fetch are not available on Amazon Bedrock. Naming either in the toolset's `configs`, even to turn it off, returns a 400 error.